Quality band, cost margin and mechanism are the three adoption gates in an eval-driven cost-reduction search for a Claude app. The first requires a held-out score within a named band of the incumbent configuration. The second requires a strictly lower cost, beyond a registered margin, at the stated pricing basis. The third requires the predicted mechanism to appear in the measurements. All three are written down before the joint confirm of (model, prompt, effort) fires. They are not chosen once its results are visible.